A nonprofit board secretary walks out of a two-hour meeting with a long transcript and a page of scribbled notes. Somewhere in there are the votes that were taken and the tasks people agreed to, and he has to pull them out.

The Unpaid Intern plugin on the Claude marketplace handles this with:

```
/debrief
```

Per the plugin's listing, `/debrief` turns a transcript or notes into four outputs: decisions, follow-ups, a meeting row and sources. Either input works, so his handwritten points typed up would do if no transcript existed. The decisions capture what the board settled, the follow-ups capture what people must do next, the meeting row is the entry for this meeting, and the sources show where the material came from.